A contractor automating admin chores for a law office copies a URL for blocking a Claude integration, checks the spelling three times, and still gets `404`. She begins to suspect that the route does not exist at all.

The route is the Set Connector Request Block endpoint, `POST /v1/organizations/connector_request_blocks/{directory_connector_id}`, and it is in beta. Every request to it must include this header:

```
anthropic-beta: ce-connectors-2026-09-16
```

A request without the header returns `404`, exactly as if the endpoint did not exist, so the response gives no hint about what is missing. If the `404` persists after she adds it, another cause is the connector itself: only one that the connector directory lists and shows to the organization can be blocked this way. The Connectors API serves Claude Enterprise organizations only, and not those with HIPAA readiness enabled.